Priya manages a budgeting app and has three piles of customer opinion: months of support chats, a survey export and notes from several interviews. She has been skimming them in the evenings and suspects she only remembers the loudest complaints.

Claude can do the exhaustive reading for her. It takes in all the feedback at once, including support conversations, NPS (Net Promoter Score) survey responses and user interview notes, and finds the themes and pain points that recur across hundreds of comments. It then synthesizes the findings into data workbooks that make qualitative feedback actionable.

Priya gives Claude access to the data, through a connector for her support tool and file uploads for the rest, then says which sources to analyze and which questions she needs answered. Her own time goes to improving the user experience instead of sorting comments.